Review work stopped crowding the main Claude Code conversation on July 22, 2026. Version 2.1.218 moved that work into a subagent running in the background, and stacked slash commands were kept as the target of the review. The command that received this change, and that a user types to start such a review, is `/code-review`.